**I'm a Go developer with a dispatcher that claims work and starts one sandbox per session. Is an environment variable the only way to deliver the session's secret?**

There are two routes, and with a sandbox per session on self-hosted Claude Managed Agents you must take one yourself. Either forward the claimed work item's `secret` into the sandbox as `ANTHROPIC_WORK_SECRET`, or pass it explicitly: `WorkSecret` in Go, `work_secret=` in Python, `workSecret` in TypeScript. In Go, `.HandleItem()` on `EnvironmentWorker` falls back to the environment variable for the secret.

The value lets its holder post that session's events and read and write the memory stores attached to the session. Hand it only to the sandbox serving that session, and never route it through an image, a shared volume or logs.